`token_lifetime_seconds` is an optional numeric body parameter of the Claude API's beta Update Federation Rule endpoint. It replaces the lifetime of access tokens minted via the federation rule and accepts values from 60 to 86400 seconds. The configured number is not always what a token gets: minted tokens are capped at `max(60, min(this value, 2 × remaining assertion validity))` seconds.

```json
{"token_lifetime_seconds": 3600}
```